**I just cloned anthropic-sdk-java. The README shows a Maven dependency snippet, so I build the repo with Maven too, right?**

No, the repository itself is built with Gradle. The Maven snippet in the README of anthropics/anthropic-sdk-java is one of two ways to install the published library into your own application, the other being a Gradle dependency line. For working on the SDK's own code, CONTRIBUTING.md names Gradle as the build tool and gives one setup command:

```sh
$ ./gradlew build
```

That single command installs all the required dependencies and builds the project, so it is the step to run when you first set up the repository.